**I have the Admin role, so I figure I can try Enterprise Frontier Safeguards and just flip the Compliance API back off if we don't want activity recorded. Correct?**

No. In a Claude Console organization that has Enterprise Frontier Safeguards (EFS), you can't turn the Compliance API off yourself, and the Admin role doesn't change that. The Compliance API comes on and begins recording activity when your organization accepts the EFS terms, even though getting access doesn't turn EFS on for any workspace.

Access itself isn't self-service to reverse either: to remove your organization's access to EFS, you contact your Anthropic account team. EFS is in beta, and this applies when you set it up on Claude Platform on AWS, so decide before accepting.